`Anthropic()` with empty parentheses creates the Python client for an async tools program in Claude Managed Agents (beta):

```python
from anthropic import Anthropic

client = Anthropic()
```

No arguments are passed, so the program depends on a credential that the SDK is able to find, for example a CLI sign-in. Two more things must be in place before the program is written: the latest version of the SDK and an agent environment.